**The shared Claude Messages API request body on three cloud platforms**

The Claude Messages API examples for Amazon Bedrock, Claude Platform on AWS and Google Cloud (Anthropic managed) send one request body that changes only in `model`. Bedrock uses `anthropic.claude-opus-5-5` and the other two use `claude-opus-5-5`. All three curl commands set `--max-time 600`. The body follows, with the tool schema shortened to one property:

```json
{
  "max_tokens": 1024,
  "messages": [{"content": "Hello, world", "role": "user"}],
  "model": "claude-opus-5-5",
  "stream": false,
  "system": [{"text": "Today's date is 2024-06-01.", "type": "text"}],
  "thinking": {"type": "adaptive"},
  "tools": [
    {
      "input_schema": {
        "type": "object",
        "properties": {
          "location": {
            "description": "The city and state, e.g. San Francisco, CA",
            "type": "string"
          }
        },
        "required": ["location"]
      },
      "name": "name"
    }
  ]
}
```